**`read_only` memory stores: tool errors and endpoint rejection**

A `read_only` memory store in a self-hosted Claude Managed Agents (beta) session is protected in the sandbox and on the server. In the sandbox, the `write` and `edit` tools refuse changes under the store's directory and return tool errors; no other memory error ever reaches the agent. On the server, the memory-store endpoints reject writes made with the session's `secret`, the per-session credential of the work item. `bash` is an exception locally: its edits go through on disk but never sync.